# A conversation about thinking control in Claude Managed Agents

Two engineers were reading through an agent configuration before a launch.

"I can't find the field for the thinking budget," said the newer of the two. "Our old script sends `thinking={"type": "enabled", "budget_tokens": 10000}` through the Python SDK."

"That setting is extended thinking, and your script calls the Messages API," her colleague answered. "A budget can be set through that API and no other. It holds on the Claude API, on Amazon Bedrock, on Claude Platform on AWS, on Google Cloud and on Microsoft Foundry. Wherever the feature is supported, the Messages API is the route. Managed Agents doesn't offer it."

"Then an agent on Claude Haiku 4.5 doesn't think at all?"

"It does. For Claude 4.5 models, Managed Agents turns on manual thinking without being asked. The budget is fixed, and neither of us can raise or lower it."

"And if we move the agent to a model newer than the 4.5 ones?"

"Managed Agents uses adaptive thinking for those. There's still no `budget_tokens` value for you to supply."

She asked what was left to adjust.

"Effort," he said. "You set it on the agent's model, and it takes the place of the budget in Managed Agents."

"Suppose one step really needs a number that I pick."

"That step has to be a Messages API request, on a model and platform that support extended thinking. Even there, the number is a target. Claude Haiku 4.5 can stop thinking well short of it, and `max_tokens` is the only hard limit. The feature is also deprecated, and Claude 4.7 and later models answer such a request with a 400 error."